The Manatal plugin for Claude can write notes on four kinds of records through `add_candidate_note`, `add_contact_note`, `add_job_note` and `add_organization_note`. It can list notes for three of those kinds, using `list_candidate_notes`, `list_contact_notes` and `list_job_notes`. Candidates, contacts and jobs therefore have both an add tool and a list tool among the plugin's listed tools.